**Q: How do I invoke the CrowdSec skill for Claude? What do I type?**

You describe what you need in natural language. The listing for the CrowdSec skill in the Claude marketplace offers six prompts to try. For setup, there are "Install CrowdSec and set up the nginx bouncer", "Enroll my Kubernetes cluster in the CrowdSec Console" and "Enable the WAF/AppSec component for my web app". For debugging, it suggests "Why isn't CrowdSec detecting SSH brute-force attacks?" Moving over from fail2ban is covered by "Migrate my fail2ban setup to CrowdSec", and a status check by "Check CrowdSec health and show me current metrics". According to the listing, the skill routes each request to the right operational workflow.